**A checkout screen that says yes or no**

A ticketing site uses Claude behind its checkout to screen purchases for fraud. A buyer makes a purchase, and the only result is "Approved" or "declined." The engineer who owns the feature has to state which class of offering it belongs to.

Claude Platform divides offerings into promptable and non-promptable, judged by what end customers can do and what they get back. A fraud check of this kind is a typical non-promptable offering, and the reason is that both its instructions and its output are limited. The end customer's action is making a purchase, and the response is one of two verdicts. The engineer should confirm that the live feature really works that way, since a product is classified by its own behavior, and then label it non-promptable.